**Q: I've spent hours polishing my first draft of a Claude prompt because I don't want to test something embarrassing. Shouldn't it be as good as possible before I evaluate it?**

It shouldn't. Claude Academy's course Claude with Google Cloud's Vertex AI advises starting the prompt engineering cycle with something simple, even if you know it isn't great and expect poor results. The initial prompt exists to give you a clear baseline, a starting measurement to improve from. The course's meal-planning example opens with nothing more than "What should this person eat?" followed by the athlete's height, weight, goal and dietary restrictions. Write a basic version like that, evaluate it, and save the refinement for the later steps, where you apply techniques and re-evaluate.